Restaurant owners send menus to a menu-layout service, whose agent runs on a self-hosted Claude Managed Agents server deployed on Kubernetes. At first every upload fails. Once that is fixed, the agent still can't see the menus, and a "download my original" link doesn't work either.

These symptoms have separate causes. The Files API is off after installation, and files can't be uploaded until it is set up on the server. On Kubernetes a second step follows: sandboxes get files only after copying is also turned on. Two limits remain even after setup. Clients can't download uploads, so the link to the original menu can't be served from the server's Files API. Workers that the team starts itself don't get files.